**What does Claude actually offer for legal work? Is it just a chatbot with a legal prompt?**

It is broader than that. Anthropic's guide "Claude for the legal industry" describes a Claude ecosystem for legal that spans four kinds of components: connectors, plugins, partner MCP apps, and pre-built agent roles. The guide names three settings for this work, which are in-house legal teams, law firms, and compliance functions. A corporate legal department, a firm, and a compliance group are therefore all within the scope that Anthropic describes. The legal plugins covered in the guide are published by Anthropic in an open-source GitHub repository.